**Why a long Claude API call from Python can end with no response**

Idle connections don't survive indefinitely on every network, and some are dropped after a period of time. A Claude API request caught by such a drop can fail or time out before any reply from Anthropic arrives. For that reason, a large `max_tokens` value shouldn't be combined with a non-streaming call in the Anthropic Python SDK. For work that runs long, consider the streaming Messages API.